**I expected the Claude Code self-hosted orchestrator's successful spawn count to equal the sessions my runners started, and they've drifted apart. Are we losing sessions?**

The gap alone doesn't show that, because the two counters measure different things and aren't comparable. `claude_code_self_hosted_orchestrator_spawn_hooks_total{result}` is the cumulative count of `spawn-runner` hook outcomes, labeled `ok`, `retryable`, or `non_retryable`. It counts hook invocations by the orchestrator, the optional process that starts runners as sessions queue. The runner's `claude_code_self_hosted_runner_sessions_started_total` counts the session child processes that a runner spawns.

Three things make the numbers diverge: a runner capacity above one, warm pools, and runners spawned again for the same session. Both processes belong to Claude Code self-hosted environments, in public beta on Team and Enterprise plans.